**We'd like our CI pipeline to watch our MCP server's behavior under load. Does the Inspector have anything for that?**

Yes. Load testing in the MCP Inspector, the reference tool for testing and debugging Model Context Protocol servers, comes with CI thresholds and baselines. The tests themselves apply concurrent or sustained load and can be driven from the web client, the CLI, or the experimental `mcpdo` connection client. For a pipeline, the CLI is the natural fit, because it is the scriptable, machine-readable client intended for CI. You select it with the mode flag at the front of the command line: `npx @modelcontextprotocol/inspector --cli`. Make sure that the CI image has Node.js 22.23.4+, 24.22.1+, or 26.12.1+, which the Inspector requires.